**Benchling connector for Claude**

The Benchling connector, part of Claude for Life Sciences, connects Claude to data in the Benchling R&D platform. Scientists ask questions and receive clear summaries, which include links back to the source experiments, notebooks and structured records. Existing access permissions are maintained while Claude works with the data. Benchling is one of the connectors offered for scientific research and discovery.